`AnthropicGoogleCloud` is the SDK client for Claude Models on Google Cloud in its Anthropic managed form. The client is documented per SDK language, along with its credentials and settings. Some features are unsupported on Claude Models on Google Cloud (Anthropic managed), and Anthropic lists which features those are.